**Where do I create the key for Compliance API directory calls, and how is it sent?**

*Total beginner. My company uses something called Centralized Management, if that changes anything.*

It can change where you go. The directory and settings endpoints of the Compliance API accept one key type only, the Compliance Access Key (`sk-ant-api01-...`). You create it in claude.ai, or at admin.claude.com if your parent organization is enrolled in Centralized Management. An Admin API key (`sk-ant-admin01-...`) is not a substitute and returns 403 Forbidden.

Each request carries the key in the `x-api-key` header, next to `anthropic-version: 2026-10-21`:

```bash
curl --fail-with-body -sS \
  "https://api.anthropic.com/v1/compliance/organizations" \
  -H "x-api-key: $ANTHROPIC_COMPLIANCE_ACCESS_KEY" \
  -H "anthropic-version: 2026-10-21"
```

That particular call lists organizations and needs the `read:compliance_org_data` scope.